# Design note: what a chargeback service should assume about project tags

**Context.** A chargeback service assigns Claude spend to cost centers. It does this by setting project tags, which are labels such as `cost_code` set to `CC-2075`, on claude.ai projects through the Admin API. Two assumptions shape the design.

**Assumption 1: access depends on eligibility, with no activation step.** The Admin API for project tags is in beta, under the beta header `ce-project-tags-2026-10-09`, and only eligible Claude Enterprise organizations can use it. An eligible organization already has access, so the rollout plan has no task for switching the feature on. The plan has a check instead: someone confirms eligibility by reading "Track spend by cost code with project tags" in the Claude Help Center. Setup still includes a tag key, the category that reports group by, which an organization owner creates in claude.ai.

**Assumption 2: `404` does not prove deletion.** A tempting shortcut is to drop a project from the service's records whenever a tag request for it returns `404`. The design rejects this shortcut, because the project tag endpoints return `404` in several different situations, including these:

- The project was deleted.
- The project belongs to another organization.
- The project is protected with trusted devices.
- claude.ai created the project for a feature of its own.

A project in either of the last two situations can be present in the organization, so removing its record would discard a valid entry. Other cases can also produce the error, which means that the service cannot infer a cause from the status code alone.

**Decision.** The service keeps the record for any project that returns `404`, marks it as untagged by the API, and places it in a queue for a person to review.